**`org_library_submission_resolved`**

`org_library_submission_resolved` is a Compliance API activity returned by `GET /v1/compliance/activities`. It records that a member's submission of a skill or plugin to the organization library was accepted or denied, or that an accepted submission finished publishing. Its `decision` field is "accepted", "denied" or "unspecified". `destination_marketplace_id` gives the marketplace the submission was accepted into and is empty on a denial. `source_plugin_version_id` is the exact version that was decided on.